The `evaluated_permission` outcome stands in for the policy name on Claude Managed Agents tool-use events that were recorded before the `evaluation` field existed. Such events have no `evaluation.type` to read, so apply a fixed mapping: `"allow"` corresponds to the `always_allow` policy, and `"ask"` corresponds to the `always_ask` policy. The mapping is meant for these older events; where `evaluation` is present, its `type` names the policy directly.